A beta header is what a Claude Platform request sends to access experimental features and new model capabilities before they become part of the standard API. Memory stores in Claude Managed Agents, which give agents persistent memory across sessions, are one example. Their requests require `agent-memory-2026-07-22` on the Claude API, Claude Platform on AWS and Claude Models on Google Cloud (Anthropic managed). On Amazon Bedrock the required beta header for memory stores is `managed-agents-2026-04-01`.